A server that routes incoming verdict requests to separate handlers needs one value to branch on. `"prompt"`, `"tool_call"`, and `"file"` are the known values, and the routing code should include a graceful path for anything else. It also shouldn't depend on every branch being used, because an organization can get certain kinds of request and never others. The value sits in the top-level `type` field of an Inference hooks frame, the JSON body Anthropic sends to a Claude Enterprise organization's AI security server. Inference hooks are limited to Claude Enterprise.